The comps-analysis skill in Anthropic's financial-services repository (market-researcher plugin) specifies where data comes from in the data-gathering step of its workflow. Claude is told to pull from S&P Kensho MCP, FactSet MCP or Daloopa MCP, which are Model Context Protocol data connectors, if they are available, and otherwise from Bloomberg or SEC. Sources are documented in the spreadsheet's notes section. The formula step that follows starts with simple ratios such as margins, progresses to multiples such as EV/Revenue, and adds cross-checks on whether the margins make sense.